During a test pass on a fitness coaching app, a QA engineer taps the button to enter a live class on an Android phone. His log shows that the call came back with a plain number, and he wonders whether that is a bug or the intended behavior.

It matches the documented behavior. The native bridge notes in the Zoom plugin, a partner-built Claude plugin for planning, building and debugging Zoom integrations, describe how the Zoom Meeting SDK React Native wrapper talks to native code. On the Android bridge, the notes say, `joinMeeting` and `startMeeting` both resolve numeric result codes.

His test should therefore expect a number when either call resolves on Android, and the app code that awaits `joinMeeting` or `startMeeting` needs to read that number as the result of the command. The same notes advise building app-level state handling around command results like these.